A non-lawyer using Anthropic's regulatory-legal plugin can view the comment tracker, get deadline reminders and log "not-filing / waived" decisions with no extra check. Logging a "filing" decision, or obtaining a comment letter or regulator-response draft for submission, is different. Claude is first instructed to check the user's role under `## Who's using this` in the plugin's CLAUDE.md, and for a Non-lawyer role to ask about attorney review and go no further without an explicit yes. This check is the consequential-action gate of the `comments` skill in the claude-for-legal repository.